A unit test in a cycling-coach app keeps failing. It uploads a ride log, starts a Claude Managed Agents session with the log attached, and asserts that the session reports the same file ID that the upload returned.

The assertion is wrong, and the mount is fine. Creating a session makes a session-scoped copy of each file resource, and the copy has its own ID. In the TypeScript SDK:

```ts
const uploaded = await client.beta.files.upload({ file })
const session = await client.beta.sessions.create({
  /* ... */
  resources: [{ type: 'file', file_id: uploaded.id, mount_path: '/data.csv' }],
})
// session.resources[0].file_id !== uploaded.id
```

The test should expect two different values. They also have different lifetimes: the copy behind `session.resources[0].file_id` is garbage-collected with the session, while the original behind `uploaded.id` stays until it is deleted with `files.delete(uploaded.id)`. An app that needs the original later should record `uploaded.id`.